**When the browser doesn't open during Claude Code login**

Sometimes the browser fails to open automatically while a user is logging in to Claude Code. A release on January 17, 2026, version 2.1.10, addressed that situation by making the OAuth URL copyable with one key press. The keyboard shortcut that it assigned to copying the URL was the letter `c`.